**Onboarding memo: who can use a Managed Agents vault, and what can be read back**

Welcome to the team. Before you create API keys or credentials for our Claude Managed Agents integration (a beta feature), learn these five properties. A vault is the set of third-party credentials tied to one end user.

1. **The boundary is the workspace.** Vaults and the credentials inside them are workspace-scoped. Any API key with access to the workspace can reference them when it creates a session. Revoking access means deleting the vault or the individual credential.

2. **The user is chosen per session.** The vault reference is passed as a session parameter. We manage our product at the level of the `agent` resource and our users at the level of the `session` resource.

3. **Secrets go in and do not come out.** The fields `token`, `access_token`, `refresh_token`, `client_secret` and `secret_value` are sensitive and write-only. No API response ever contains them, so do not plan on looking up a stored token later.

4. **Environment variable secrets should have a host list.** For an `environment_variable` credential, the `allowed_hosts` array in `networking` determines which outbound hosts the secret can be substituted for. Choose `"type": "limited"` with specific hosts. This is strongly recommended, because it keeps the key from ever being shared with unauthorized hosts. Reserve `"type": "unrestricted"` for callers whose domains cannot be listed ahead of time.

5. **Transcripts stay until deleted.** Sessions are stateful resources, and their transcripts persist until someone deletes them. Managed Agents, vaults included, is not eligible for zero data retention (ZDR), except for self-hosted Managed Agents under Legacy ZDR.